The description of tres-invoice-bill-matching, a skill in the TRES Finance plugin for Claude Code, says when it should trigger: whenever a user wants to match, link, close, reconcile or sync an invoice or bill against a blockchain transaction. Its example phrases include "match this invoice to a transaction", "set up this tx as AP", "match AP/AR" and "what bill does this tx pay". One limit applies. The skill is meant only for explicit intent to match or close accounts payable (AP) or accounts receivable (AR) items.